A long agent run on the Claude API spends tokens in four places: the model's thinking, the tool calls it emits, the tool results it reads, and its output. A developer can tell the model how many tokens it has for all four together, and a supported model such as claude-opus-5-6 then paces itself against a live countdown and wraps up cleanly. The figure is advisory. This beta capability is called a task budget.